**Q: My to-do list for our Claude Desktop third-party deployment is a bit of a grab bag. I want to set company-wide instructions, stop the app from handling claude:// links, and manage bringing data over from Claude.ai. What am I looking for?**

Each item has its own managed-configuration key in Claude Desktop on 3P (third-party deployments). For company-wide instructions, use `organizationInstructions`, shown in the app as "Organization instructions". The link setting is `disableDeepLinkRegistration`, labeled "Disable claude:// deep-link handling". Importing data is handled by `claudeAiImport`, whose app name is "Claude.ai data import". You will find all three under the Capabilities category, and all three also work with the Admin Console.